**Finance wants spend figures for Cowork. Can I add them up from Compliance API transcripts?**

*I already ingest every session, so reusing that data would be handy.*

Transcripts can't supply those numbers. Compliance API session transcripts contain no token usage, no cost, and no latency data. That's true of local sessions, which run on users' machines, and of remote sessions, which run in the cloud. What they hold is conversation content: user prompts, assistant responses, and tool calls and results.

For the finance report, call the Claude Enterprise Analytics API, which is where token usage and cost are available. Keep your Compliance API ingestion for reading what was asked and answered.